A lawyer who has just joined a company as in-house privacy counsel wants a drafting assistant that works from her team's own positions and style, and she would rather hand over existing documents than write a long briefing. The privacy-legal plugin, in Anthropic's GitHub repository anthropics/claude-for-legal, has a skill for this called cold-start-interview. It interviews the user to learn their privacy practice, then writes a practice profile, a plain-text file named CLAUDE.md. The profile draws on three of the team's documents: its privacy policy, its template data processing agreement (DPA), and one reference privacy impact assessment (PIA). She starts it with:

```
/privacy-legal:cold-start-interview
```

Because the profile is built from her answers and her real documents, it records how her team actually works.